A retired bus driver named Tomasz receives a text saying a parcel is being held and asking him to tap a link to pay a small fee. He is expecting a delivery, so he cannot tell whether the text is genuine, and he does not want to tap the link to find out.

With the Norton plugin for Claude, Tomasz can share the text in his conversation with Claude instead of opening the link. Norton's listing says users can share suspicious emails, texts, messages, images, or links and receive instant analysis and clear cyber safety guidance. Images are on that list, so a picture of the message is another thing he could share. The stated aim, in Norton's words, is "to help you avoid phishing, scams, and malicious content before you click", which matches Tomasz's position: he has not clicked yet.